Global instructions in Claude Cowork are standing instructions that Claude applies to every Cowork session. They suit things like your preferred tone, the output format you want, or background on your role. To set them, open Settings > Cowork, click "Edit" next to Global instructions, type your text in the box and click "Save." If you have the new Claude experience, which combines chat and Cowork, they are instead part of Instructions for Claude and apply to every conversation.